**An aquarium helper borrows a colleague's settings**

Reef tank owners enter water test readings into an app that works out dosing. The app still runs on a Claude 4.5 model. Wanting more careful arithmetic, the developer pastes in a reasoning setting from a colleague's newer project, `thinking: {"type": "adaptive"}`. The Claude API answers with a 400 `invalid_request_error`:

```text
adaptive thinking is not supported on this model
```

Models that support only extended thinking, meaning Claude 4.5 and earlier models, reject the `adaptive` type. Extended thinking is the mode they accept, and it is configured with the `enabled` type plus a token budget. `N` stands for the number of tokens she chooses:

```text
thinking: {"type": "enabled", "budget_tokens": N}
```

That setting belongs with the older model. Claude 4.7 and later models reject `"enabled"` with a 400 of their own, so an upgrade means changing it again.